**The `<repository>@<digest>` form for custom MCP tunnel images**

`<repository>@<digest>` is how `.env` refers to an image that you built for a forward proxy in a Docker Compose deployment of a Claude Enterprise MCP tunnel. `PROXY_IMAGE` takes your build of `tunnel-gateway`, and `TUNNEL_CLIENT_IMAGE` takes your build of `tunnel-client`.

```bash
PROXY_IMAGE=<repository>@<digest>
TUNNEL_CLIENT_IMAGE=<repository>@<digest>
```

Make this change for each image that you built, if any. Every host also has to be signed in to your registry.